Questions and summaries about Egnyte content are handled by `ask_document`, `summarize_document` and `ask_ai_assistant`, while `ask_agent`, `get_agent_ask_status` and `list_agents` are the tools concerned with agents. This group of six comes from the Egnyte MCP server, the integration that the Claude marketplace lists under the name Egnyte for searching and analyzing Egnyte content.